To compare approved budget with actual spending on a measured latency search for a Claude API workload, look where the report sets out the decision rules fixed in advance. The search commits to those rules before it sweeps configurations on the eval, and the report shows them next to both budget figures. This addition to the standard latency-optimization report is titled "the rules written beforehand".